# Reading the first invoice after adopting Claude Fable 5.2

A team replaced Claude Opus 5.5 with Claude Fable 5.2 on the Claude API and wants to explain its new spending. No request failed, so the causes lie in prices and behavior. Three are worth separating.

**List prices.** Claude Fable 5.2 charges $8 USD per million input tokens and $40 USD per million output tokens, against $4 and $20 for Claude Opus 5.5. For 3 million input and 0.5 million output tokens, that is $24 + $20 = $44, compared with $12 + $10 = $22. Fast mode shows the same ratio: $16/$80 against $8/$40, or $88 against $44 for those volumes. Prompt cache reads don't move, at $0.20 USD per million tokens on both models.

**An unstated effort level.** The arithmetic above assumes equal token counts, which needs checking. The `effort` parameter sets how deeply the model thinks, and its default is `medium` on Claude Opus 5.5 but `high` on Claude Fable 5.2. Requests without `effort` moved up one level with no error, and the only evidence is different cost, latency and results. The fix is to set `effort` explicitly and repeat the effort sweep on the team's own evals.

**Conversations that went back to Claude Opus 5.5.** If a router returns some conversations from Claude Fable 5.2 to Claude Opus 5.5, expect higher cost and latency on the first turn after each switch. Claude Opus 5.5 can't read Claude Fable 5.2's thinking blocks, so the API removes them before the model receives the request. The removed blocks aren't billed, the request succeeds with its text and tool calls, and the following turns proceed without that reasoning.